Getting accessibility instructions written for a repository or a coding agent is one of the jobs that Deque's Axe Accessibility plugin covers. Typical wordings include "add axe instructions to my repo", "bake a11y into my coding agent" (a11y stands for accessibility) and "generate accessibility instructions". The Claude marketplace listing ties requests like these to the skill named `mcp-generate-instructions`.